An independent consultant is advising a client whose developers use AI only while typing code. The client asks whether anyone has applied it earlier and later in the process as well. The Medgate pilot of Claude Code is one such case. Anthropic's case study says the solution at Medgate, a telemedicine provider in Switzerland and Germany, is built on the development framework of OWT, the consulting firm that partnered with it. That framework integrates AI at every stage, from requirements definition through testing and deployment. In the pilot this meant that business analysts used Claude to write technical specifications, the team turned specifications into working features with Claude Code, test cases were written faster, and every pull request received an AI-enhanced review before merging.